# The two templated files of a matter workspace

In the corporate-legal plugin of Anthropic's claude-for-legal repository, the `matter-workspace` skill supplies templates for two files in each matter's folder. One, `matter.md`, describes the matter. The other, `history.md`, records what happened in it.

The `matter.md` template opens with a work-product header. That header differs by the user's role, following the plugin config's `## Outputs` and `## Who's using this` in the practice-level CLAUDE.md. Four fields come after the title:

```markdown
**Slug:** [slug]
**Opened:** [YYYY-MM-DD]
**Status:** active
**Confidentiality:** [standard / heightened / clean-team]
```

Six sections follow: Parties, Matter type, Key facts (2–5 sentences), Matter-specific overrides, Related matters and Notes on confidentiality.

Two of them capture what sets a matter apart. "Matter-specific overrides" holds any deviation from the practice-level playbook that applies to this matter and only this matter. The template illustrates it with a limitation-of-liability cap, a negotiating tone and a governing law. "Notes on confidentiality" is filled in for heightened or clean-team matters. It explains why the level applies, who may see the matter files, and whether cross-matter context (reading files across matter folders) is permissible even if it is globally on.

The `history.md` file is an append-only event log with the most recent entry at the top. Its seed is one dated entry:

```markdown
## [YYYY-MM-DD] — Matter opened

Intake completed. Slug: `[slug]`. Status: active.
```

That first entry also has room for any initial context worth preserving beyond `matter.md`, such as a note that the matter was opened in response to an inbound MSA draft from the counterparty.